**How do I spell the organization list parameter in curl?**

*Of our three child organizations, one has no access to project tags. My curl call to the Usage and Cost Analytics API uses the parent key, filters by project, and gets `400`.*

That error is expected: with a parent organization's key, grouping or filtering by project fails if any organization that the request reads lacks access to project tags. List the other two organizations in `organization_ids`. The spelling varies:

| Client | Name |
| --- | --- |
| curl | `organization_ids[]` |
| Java | `organizationIds` |
| PHP | `organizationIDs` |
| C# | `OrganizationIds` |
| Go | `OrganizationIDs` |

The other rules for parent organizations continue to apply after this change. Reports by project and project tag are in beta, under the header `analytics-usage-cost-2026-08-24`.